**Q: The self-hosted option for Claude Managed Agents looks right for my team, but I can't find a toggle that enables it. What am I missing?**

Access comes by request. Contact your Anthropic account team and ask for self-hosted Claude Managed Agents, the setup in which the Managed Agents server is your own.

Before you write to them, check whether your company already has it. If you belong to a Claude Console organization that was granted access, sign in to the Claude Console at https://platform.claude.com and switch to that organization. If none of your organizations has access, the account team is the one to ask.